What should be done, who owns it and on what timeline: a one-page executive briefing can put all three on a single numbered line, written as `[Action] - [Owner] - [Timeline]`. That is how each item under Recommended Actions is formatted in the template of the executive-briefing skill, a skill in Anthropic's GitHub repository anthropics/claude-agent-sdk-demos that turns research findings into executive-ready briefings.